Teams running on Amazon Bedrock, teams operating a self-hosted Claude Managed Agents server, and teams whose chosen model lacks support share one rule: they create their Claude Managed Agents sessions without async tools, the feature that keeps an agent active during running tool calls. When checking whether the rule applies, distinguish the two kinds of self-hosting. The one to look for is the self-hosted server, which is separate from a self-hosted sandbox despite the similar name.